While reviewing a repository she just inherited, Amara runs a script that prints its Claude Code configuration. The output shows `bypassPermissions` as the default permission mode, and she wonders whether agents in this project really run that way.

The script uses `resolveSettings()` from the TypeScript Agent SDK, an alpha function whose API may change before stabilization. Its snapshot returns `permissions.defaultMode` as-is from every settings tier. It can therefore include the `'auto'` and `'bypassPermissions'` values from project and local settings, which a live session ignores.

```typescript
import { resolveSettings } from "@anthropic-ai/claude-agent-sdk";

const { sources } = await resolveSettings({ cwd: "/path/to/project" });

for (const { source, settings } of sources) {
  console.log(source, settings.permissions?.defaultMode);
}
```

The `sources` array holds the raw settings of each source. If Amara finds that the value comes from project or local settings, a live `query()` session ignores it.